**A daily renewal job sounds like a new certificate every day. Is that what the MCP tunnel Helm chart does?**

No. With programmatic access, Anthropic's chart for MCP tunnels (research preview on Claude Platform) deploys a CronJob named after the Helm `fullname` with the suffix `-cert-renew`. It runs `setup renew-cert`, and two values govern it:

- `serverCert.cronSchedule` decides when the job runs. The default is `0 0 * * *` UTC, once a day.
- `serverCert.renewBefore` decides how near to expiry the server certificate must be before the job acts. The default is 30 days.

Outside that window, a run is a no-op. The automation doesn't remove your responsibility: keep monitoring expiry and confirm that renewal completes.